**Sandboxed writes to sensitive home folders in Claude Code**

A shell command that runs inside Claude Code's sandbox on macOS, Linux or WSL lost default write access to some sensitive folders in the home directory with release 2.1.326. A user or administrator whose sandboxed command needs one of these folders has a possible remedy, which covers only some of them: allow the folder in user or managed settings with `sandbox.filesystem.allowWrite`.